Testers on Priya's team complain that Claude asks permission for her websites again, although they approved them yesterday. Priya has been adding a fresh preview hostname with each build of her design review tool.

The repeated prompt is expected for an MCP App served by a custom connector, a connector that a user adds to Claude by URL. Claude lists the origins that the app declares in `frameDomains` for its embedded sites, the websites it loads in an `<iframe>`, and asks the user to allow them. Claude can ask again, for example in a new conversation, or when the developer declares an origin the user hasn't seen listed.

Priya should keep the list of origins short and stable, and still expect new requests. Embedded sites for custom connectors are available only to a limited set of organizations, and not in every conversation.